The `otelHeadersHelper failed` warning in Claude Code is cleared by repairing the `otelHeadersHelper` script, which provides OpenTelemetry export headers. Run `/status` first to read the failure detail, such as the script's exit code followed by its error output. Then change the script so that it exits 0 within 30 seconds and prints a JSON object of string header values on stdout. If your organization deploys the script through managed settings, ask whoever maintains those settings to fix it.